**Do I need to spell out in my prompt which folder the agent should save its report to?**

*Self-hosted Claude Managed Agents with the Files API preview and sandbox copying working. I want users to download whatever the agent produces.*

Your server already tells the agent about the right place, which is `/mnt/session/outputs`. Files that the agent writes under that directory are the ones clients can download. Input travels through a different path: a file you attach as a session resource shows up under `/mnt/session/uploads`, and it is read-only there. An agent that cleans up an attached dataset therefore reads the original from `/mnt/session/uploads` and writes the cleaned version under `/mnt/session/outputs`, where your client can collect it.